**We've got a new office IP range to allow. If I POST just that range to the IP allowlist endpoint, it gets added to the existing ones, correct?**

No, and doing that would drop your other ranges. The Claude API beta endpoint Replace IP Allowlist replaces the organization's IP allowlist with a new list in one atomic write, and ranges that the request leaves out are removed:

```
POST /v1/organizations/ip_allowlist
```

Send the complete list you want, meaning the ranges you are keeping plus the new one. You can read the current list first with `GET /v1/organizations/ip_allowlist`. Replacing the list does not turn enforcement on or off, so the allowlist stays enforced or unenforced as it was before the call.